A client scope represents one MCP server scope in a Keycloak realm that accepts workload authorization grants from self-hosted Claude Managed Agents. It carries the same name as the server's scope. On its **Settings** tab, **Include in token scope** is on. On its **Mappers** tab, an **Audience** mapper has the MCP server's URL in **Included Custom Audience**. The administrator adds the finished client scope to the deployment's client as optional.